Each `AskUserQuestion` question in the QuickDesign skill (anthropics/claude-plugins-community) follows a fixed shape: one short header of at most 12 characters, such as `Model`, `Style` or `Approve`; one clear question sentence; and 2-4 options, each with a `description` naming the tradeoff in cost, quality, time or capability. Picker gates use `multiSelect: false`, and `true` is reserved for cases where "select all that apply" makes sense. Because the UI adds an "Other" free-text option automatically, Claude never includes one itself.